Some settings can be removed from an existing Claude Managed Agents deployment (a configured instance of an agent, in beta), and others can only be swapped for new values. The spend ceiling, description, session resources, cron schedule and vault IDs are removable through `budget`, `description`, `resources`, `schedule` and `vault_ids`. The agent, environment, initial events and name are not: `agent`, `environment_id`, `initial_events` and `name` cannot be cleared. Null is also not allowed for `async_tools`. These rules belong to the Claude API's Update Deployment endpoint, `POST /v1/deployments/{deployment_id}`.